Suppose a developer wants Messages API requests or Claude Managed Agents to use a private Model Context Protocol (MCP) server, and the company already reaches that server from claude.ai through a Claude Enterprise tunnel. The existing tunnel is not the one to use for this purpose. Access from the Messages API and Managed Agents calls for its own setup: a separate MCP tunnel on Claude Platform.